A real-estate listing agent in a brokerage's sandbox begins getting refused a few minutes after the back end renewed that brokerage's credentials. The renewal code logged success but kept serving the older token, assuming it would run out its full hour.

In Linked billing on Claude Platform OAuth (a Beta Service), a refresh supersedes both tokens. The response from `https://auth.claude.com/v1/oauth/token` holds a new `access_token` and a new `refresh_token`. Their lifetimes, in seconds, are in `expires_in` and `refresh_token_expires_in`. The earlier access token stops working within a few minutes, and the returned refresh token replaces the one that was sent. In Python, with `response` as the refresh call's HTTP response:

```python
tokens = response.json()
new_refresh = tokens["refresh_token"]
refresh_lifetime = tokens["refresh_token_expires_in"]
new_access = tokens["access_token"]
access_lifetime = tokens["expires_in"]
```

Store the new refresh token, then hand the sandbox the new access token promptly.